**Q: A PDF that Claude generated is still around after the chat was removed. Is that a bug?** It dates from September 2026. We're on Claude Enterprise and used Delete chat in the Compliance API.

**A:** The date is a likely explanation. Any file that Claude gave a user before October 8, 2026, can remain, whichever way the chat gets deleted. In the unified Claude experience, the general rule is that deleting a chat takes almost all of the files Claude gave the user with it. "Almost all" leaves room for survivors, and there is one more exception: a file is not deleted with the chat while another chat or project in your organization uses it. To remove such a file, pass its `claude_file_` ID to the Delete file endpoint.